An identity engineer learns that his agency will split its Claude users into five groups, one for each bureau. He blocks out a week on his calendar, expecting to wire up the agency's login system five separate times.

With Claude for Government, he does the work once. Each bureau's group is an organization, and the agency's overall deployment above them is the tenant. The single sign-on connection belongs to the tenant, and all of the organizations share it. Identity is configured one time and every organization uses it, even though each organization keeps its own owners, members, seat assignments and configuration. A tenant administrator makes the connection on the Identity and access page. Routing rules then decide which organization each person joins, so five bureaus need suitable rules and only one connection.